# How to prepare the procedure-coding skill for an evaluation

Procedure-coding is a skill in the Claude for Healthcare plugin, kept in Anthropic's anthropics/healthcare repository on GitHub. Given encounter documentation, it assigns CPT and HCPCS Level II procedure codes. These steps prepare a trial of it.

**1. Install the plugin.** The healthcare skills come as one bundle:

```
/plugin marketplace add anthropics/healthcare
/plugin install healthcare@healthcare
```

**2. Choose a test environment.** The whole plugin is experimental and is provided as-is for evaluation against test or sandbox systems. It has not been validated for clinical use and is not a medical device.

**3. Confirm that `hcpcs_codes` is available if Level II codes are needed.** This MCP (Model Context Protocol) connector is a requirement for HCPCS Level II coding. According to the skill's README, Level II codes will not be proposed from memory. The connector's four tools are:

- `search_codes`
- `lookup_code`
- `validate_code`
- `list_codes`

**4. Check whether a `cpt_codes` connector is configured.** CPT coding can proceed without one. In that case, the README says, the skill proposes CPT codes from model knowledge and flags them as pending verification against the user's licensed CPT source. The evaluator then needs that licensed source on hand to check the flagged codes.

**5. Arrange for a qualified reviewer.** The plugin's README warns that nothing in it should drive patient-care or coverage decisions without qualified human review, and that warning applies to the procedure codes this skill assigns.